Readers of a library catalog app see short book summaries that Claude produced, but the app gives them no text box and no way to steer what Claude writes. The developer, working through Claude Platform's eligibility check for zero data retention (ZDR), isn't sure where these readers fit.

They are end users, meaning people outside the company who use its product or service. The term differs from end customers, which are the customers, such as library systems, that the company would offer ZDR to.

When end users can't direct or prompt the model, the company's next step is to classify each offering in its product. If the Anthropic account team then confirms that the company has only non-promptable offerings, the Platform Zero Data Retention terms aren't needed for them, though the account team should still be asked how the check applies.